**A tool marked `turned off by your organization`**

If the `/mcp` tool list in Claude Code shows a claude.ai connector tool labeled `turned off by your organization`, Claude doesn't have that tool: Claude Code removed it before it could reach Claude's tool list. The label appears in sessions where Claude Code fetches connectors from claude.ai itself, such as terminal or VS Code sessions, and it means the organization has set the tool to `blocked` in its connector tool controls.